Reading someone's inbox and triaging a whole support queue call for different MCP authentication in Claude Managed Agents. The email reader acts for a specific person, so that person's token belongs in a vault. The ticket triager handles every new ticket and represents nobody in particular, so it can present its own identity to the OAuth-protected MCP server. The feature that provides this identity is the workload authorization grant (WAG), offered by request as a Claude API beta.